**What a turn-scoped system message does for a silent agent**

The turn-scoped system message, a system message whose scope is a turn, gives a Claude API application a means of asking Claude for a progress update. It fits the case where an agent keeps calling tools and has stopped reporting on its work. Anthropic's thinking examples include one built around it, titled "Reminding a quiet agent to send progress updates," where the application sends the message after counting silent tool-calling steps.